**Tool calls and turns are counted differently**

Five tool calls can fit into three passes of the Claude Agent SDK loop. Take an example run on "Fix the failing tests in auth.ts". One `Bash` call running `npm test` comes first. Two `Read` calls, on `auth.ts` and `auth.test.ts`, share the second pass. An `Edit` and a second `Bash` test run share the third. Every call produces its own `AssistantMessage` in the stream. A closing text-only response adds one more pass, which brings the session to four turns.